**Q: I thought Claude would only answer in the chat or maybe hand me a spreadsheet. Can it write up a campaign review as an actual document?**

It can produce a Word document as well. In Claude Academy's campaign analysis example, Claude created a detailed Word analysis of 10-15 pages alongside an Excel dashboard. The document contained an executive summary, a "What Is Working" part on top performers and success patterns, a "What Is Not Working" part on underperformers and root causes, and strategic recommendations set out as a Q4 action plan. To get both files, ask Claude for a dashboard and an analysis report when you share your campaign data.